**Code review question: my migration script removes the old EFS bucket from the workspace, then adds the new one. Anything wrong with that sequence?**

Drop the removal step. Under Enterprise Frontier Safeguards (EFS, in beta), detaching the old customer-owned bucket first can send new Sealed Safety Data to Anthropic-managed storage.

With the Admin API, the script should do this instead:

1. Register the new bucket and activate it.
2. Update the workspace with `POST /v1/organizations/workspaces/{workspace_id}`, setting `inference_data_privacy.safeguards_storage` to type `external` with the new bucket's ID in `external_storage_id`.
3. If `transcripts_storage`, the field that sends Transcripts and Safety Cases to a bucket, names the old bucket, set it to the new bucket's ID in that same request.

The attach doesn't take effect right away, so allow for a delay after the update succeeds.